**Q: My team has tried a few commerce integrations, and I want to check my understanding before we add another. The droplinked plugin for Claude is meant for looking things up, not for changing anything. Is that right?**

Yes, that matches how it is described. The Claude marketplace listing for droplinked calls the plugin "Read-only agentic-commerce discovery." Read-only means retrieving information without modifying it, and the stated activity is discovery. The listing frames the plugin's job as discovering and verifying products across droplinked's KYB-attested merchant network. Its tool names are consistent with that description, since all seven begin with `find_`, `get_` or `verify_`. Examples include `find_inventory`, `get_feed` and `verify_brand_attestation`.